The analyzer subagent's deliverable, in hill-climbing a Claude-powered app against a fixed eval, is one concrete change to the artifact being iterated on, such as a system prompt or skill file. It arrives as a unified diff. The analyzer first names the single behavior that most often costs the round's target metric, and the diff goes after that behavior. Several places in the artifact may be edited, provided that every hunk serves the same behavior.